**Q: AI gave me a great result on my last report. Can I just trust it from now on and skip the checking?**

One good result isn't a reason to stop checking. Claude Academy's AI Fluency for Small Businesses course advises building validated approaches rather than relying on blind trust, and the way to do that is to document what works so you can replicate it next time.

For your report, that could mean writing down how you prepared the data, what you asked for, and how you confirmed the answer. The course treats checking as part of every AI interaction under the name Diligence: verifying the output against what you know and taking ownership of the result.